**Beginner question: how do I hand a Claude Managed Agents agent its skills and input documents on Amazon Bedrock? Every tutorial starts with an upload.**

Skip the upload, because those tutorials describe the Claude API. Claude Managed Agents on Amazon Bedrock (beta) has neither a Skills API nor a Files API, and it ships no prebuilt skills.

A skill there is a folder in the sandbox, the place where the agent's tools run. For input documents, a new session names files and folders in that sandbox.

Amazon S3 is a second location, provided the sandbox is Amazon Bedrock AgentCore Runtime. With AgentCore Runtime, skills can be folders in Amazon S3, and a new session can name files and folders in S3 buckets.